Enabling HIPAA readiness in the Claude Console follows a fixed sequence. You download the Business Associate Agreement (BAA) and the HIPAA Implementation Guide, and then you accept the agreement as an authorized legal representative of your organization. Each step becomes available only after the prior document has been downloaded. The resulting enablement for Claude API access is bound to the exact BAA version that you downloaded.